# Practice problems: cost and speed choices on Claude Platform

**1. A job must review thousands of unrelated contracts, far more text than one context window. If a second model proves justified, which strategy fits?**

An orchestrator, in which the frontier model delegates the bulk work. Independent documents that exceed a context window are its best case. The advisor strategy, in which a smaller executor model escalates on demand, suits serial work with occasional hard decisions.

**2. Logs show that Claude Haiku 5.5 never called the advisor tool (beta) attached to its requests. Was the tool free?**

No. The definition is about 1,000 prompt tokens on every request. With a never-consulted Claude Opus 5.5 advisor on GPQA Diamond, Haiku 5.5 at `medium` cost 12% more per question and Claude Sonnet 5.5 at `high` cost 25% more.

**3. A colleague promises that telling an agent time matters and showing it the elapsed time will roughly halve latency on any workload. Is that supported?**

Only on one of three measured sets. A single Claude Opus 5.5 agent at `medium` finished the median DRACO research task in 47% less time for 60% less money, with an average score 4.1 points lower. The typical saving was 14% on HLE and 7% on an internal physics set, where the score dropped 3.0 points.

**4. What does this setting do, and what is the catch?**

```
speed: "fast"
```

It selects fast mode on Claude Fable 5.2 or Claude Opus 5.5: up to 2.5x the output tokens per second at double the standard token prices. Switching speed in the middle of a conversation misses the prompt cache.